**I set `limit` when listing a workspace's rate limits and got a partial result. How do I fetch the rest? Do I pass a page number?**

You pass a cursor, not a number. When `limit` cuts short a response from the Claude API's List Workspace Rate Limits endpoint, the response includes `next_page`, an opaque string. Send that string back as the `page` query parameter on your next request:

```bash
curl "https://api.anthropic.com/v1/organizations/workspaces/$WORKSPACE_ID/rate_limits?limit=10&page=$NEXT_PAGE" \
    -H 'anthropic-version: 2026-10-21' \
    -H "Authorization: Bearer $ANTHROPIC_API_KEY"
```

Here `$NEXT_PAGE` holds the `next_page` value from the previous response. Continue until `next_page` is `null`, which means no entries remain beyond that response.